**Blocking network devices, but not local apps, in Claude Desktop's browser**

An admin who runs a third-party deployment of Claude Desktop may want to stop sites in the built-in browser from reaching devices on the network. That block is possible, although it extends only to devices; apps on the user's computer cannot be blocked the same way. The setting that admins use for this device blocking is `builtinBrowserBlockedDomains`.